`sandbox_egress_restricted` is an error code that the Claude API's Archive Federation Issuer endpoint (`POST /v1/organizations/federation_issuers/{federation_issuer_id}/archive`) can return. It comes with HTTP status 403, and it appears in the response body as the value of `error.details.error_code`. The endpoint can also return the general HTTP errors that any Claude API method may produce.